**Multi-processor businesses in month-end-prep**

The multi-processor rule in the month-end-prep skill's settlements reference, part of Anthropic's Small Business plugin, applies to businesses that take payments through more than one processor. It says to run the reconciliation logic independently for each processor and then aggregate the flags. A QuickBooks deposit should not be flagged until all connected processors have been checked, since one that doesn't match PayPal may legitimately be a Square payout.